`@inline` is the id suffix Claude Code gives to a plugin that loads for one session only. A plugin receives it in any of these cases: you started Claude Code with `--plugin-dir` or `--plugin-url`, you set `CLAUDE_CODE_PLUGIN_DIRS`, or an Agent SDK app passed the `plugins` option. Such a plugin is on for the session, with two exceptions. Its manifest can set `defaultEnabled: false`, or a settings file can set `"<name>@inline": false`.